**Vambe's barriers before Claude, compared with what it reported afterward**

Vambe, a Chilean conversational AI startup, faced three technical barriers before integrating Claude. The Claude Platform case study on Vambe lists them and reports improvements, mostly crediting "Claude" without naming a model version.

| Barrier before Claude | What was reported with Claude |
|---|---|
| Earlier models lost context mid-conversation or repeated information. | Co-founder Diego Chahuán said Claude could resume a conversation from three days earlier and recall what was discussed, which prices were quoted and which objections came up. He said this "meant fewer lost deals." |
| Earlier models struggled with regional language variations. | The case study says Claude kept conversation quality steady across the Spanish of Mexico, Colombia, Argentina and Chile, with no separate models or extensive fine-tuning. |
| Vambe needed a model that reliably followed complex instructions when updating customer relationship management systems (CRMs), processing payments and scheduling appointments. | Chahuán said function calling reliability was "the main difference," and that Claude got it right far more consistently than other models. |

The case study counts the first two rows as a single barrier. The remaining barrier was lead qualification: other models lacked the nuanced judgment to tell a customer who was ready to buy from one who was only browsing.

Function calling is what lets an AI agent execute actions rather than only reply to messages. Chahuán explained why errors there are serious: when a model misunderstands a function call or executes it incorrectly, "it doesn't just break the conversation—it costs the customer money or damages their reputation."